File downloads and uploads are both possible in a Claude artifact. An artifact can give people a file to save, like a spreadsheet or PDF of its entries, when someone asks Claude for it, for example "Add a button that downloads this week's priorities as a spreadsheet." Uploads work for people in the organization who can edit the artifact. They can add files such as images, PDFs or spreadsheets saved as CSV.